Only what the supervising attorney types or approves gets added to a clinic's configuration. Personal Claude history, other conversations and the CLAUDE.md in the home directory are all left unread during setup, and even a detail mentioned earlier in the same conversation requires Claude to ask first. The profile comes from interview answers plus uploads: handbook, filing guides, local rules, intake forms and example case files. These data-source rules belong to the cold-start-interview skill of the legal-clinic plugin in Anthropic's claude-for-legal GitHub repository.